An organization using Claude on a Team or Enterprise plan may not want a skill to reach all staff before someone responsible has looked at it. An approval step is available for this, in which an Owner signs off first and the skill goes to everyone afterward. To put that step in place, open Organization settings > Plugins & skills and confirm that Publishing has the value Requires review.